Owen coordinates volunteers for a food bank and has begun handing browser chores to Claude in Chrome, the Chrome extension. Some chores end in an email to volunteers, a social media post or a submitted form, and he wants to read each one before it goes out under his name.

He shouldn't assume a pause will always come. Whether Claude in Chrome asks for approval before clicking "send," "publish," "post," "submit" or a similar action button depends on two things: what he requested and his permission mode. This covers sending emails, posting to social media, submitting forms and messaging others on his behalf.

To review these actions first, Owen says so in his prompt and considers switching the permission mode to Manually approve. In the classic side panel, that mode is called Ask before acting.